**Adding system-level guidance after a session has begun**

Partway through a Claude Managed Agents session, a developer may want to give the agent further system-level direction. Editing the agent's configured `system` field is not an option, because its value stays the same for as long as the session lasts. The available route is to append the guidance by sending a `system.message` event, provided that the session's model supports it. Managed Agents is in beta under the header `managed-agents-2026-04-01`.